`read_console`, a browser tool in the Claude Messages API, returns console output: log entries, errors and warnings, one line per entry. It covers what has accumulated since the driver attached to the tab and since the last read. For a tab that predates the attach, an empty result does not mean there was no traffic.

```
name: "read_console"
toolset_name: "browser"
input: BrowserReadConsoleInput
```